# How to set up a morning briefing in Cowork

Cowork, a workspace in Claude, can pull Slack, Notion and a web dashboard into one briefing. These steps take you from installation to a first result.

1. **Start a session.** Download Claude Desktop and start a Cowork session. You can instead go to Claude.ai with remote sessions, after checking that they are available on your plan.
2. **Add connectors.** Connectors are how Cowork reaches your tools. Add them for Slack, Notion and any other tool you want covered.
3. **Give Claude dashboard access.** Install Claude in Chrome and add it as a connector. With it in place, Claude opens your dashboard in a new browser tab, reads it directly, and pulls the metrics and context alongside your Slack and Notion data.
4. **Write the prompt.** Say how the briefing should be structured and what counts as urgent. Name your sources, including the dashboard URL. Then list the sections you want, for example dashboard items that are red or trending down, Slack threads that mention you, threads you are not in but should probably know about given your current tasks, and tasks due this week with whatever is blocking them.
5. **Answer Claude's questions.** After that first prompt, Claude may ask which channels matter most, what timeframe to cover, or how to format the briefing.
6. **Review the plan.** Claude then builds a plan that you can read in the sidebar. This stage helps it run more independently and deliver something closer to finished.